**Q: Quick sanity check on the OpenShell sandbox demo in anthropics/claude-quickstarts: the agent could write its own program to `/workspace` and then execute it, couldn't it?**

Yes, and it can do the same in `/tmp`. In this NVIDIA OpenShell demo for Claude Managed Agents, those are the only two places where the sandbox can write files, and both are executable as well as writable. The agent runs arbitrary bash, so it can write a program in either directory and run it.

The new program runs under the same policy as the rest of the sandbox. The file and network rules in `policy.yaml` still apply to it.